**What should I prepare before leaving PgBouncer transaction mode?**

*I'm new to operating self-hosted Claude Managed Agents, and I've been told to move off PgBouncer transaction mode before we upgrade to 0.20.0. What do I set up first, and will users notice?*

Start with connection limits. Both the database and any pool must allow 29 connections for each server on Docker Compose, or 58 for each server on Kubernetes. Two Kubernetes servers, for example, need 116.

Next, pick one of two switches: connect the servers directly to the database, or keep PgBouncer and change it to session mode.

Users might notice, since requests can fail during the switch, so schedule it for a quiet time. Whichever option you pick, let any restart complete, then start a session to confirm that the servers work.